Appointment reminders at a veterinary clinic chain come from a Java backend, and one developer has been calling Claude from it by gluing JSON strings together and posting them by hand. Each new request field means more fragile string work, and some calls should run without holding up the booking flow.

The Anthropic Java SDK replaces that code. It gives Java applications access to the Claude API and creates requests with the builder pattern: chained method calls set each field, and `build()` produces the finished request. It supports synchronous operations as well as asynchronous ones, and the default client shown here is called synchronously. The library needs Java 8 or later.

```java
AnthropicClient client = AnthropicOkHttpClient.fromEnv();

MessageCreateParams params = MessageCreateParams.builder()
    .maxTokens(1024L)
    .addUserMessage("Write a friendly vaccination reminder for a dog named Biscuit")
    .model(Model.CLAUDE_OPUS_5_6)
    .build();

Message message = client.messages().create(params);
```